`api.markifact.com` is the address that the Markifact connector connects to. That connector ships alongside two components: `getting-started`, aimed at onboarding, and `facebook-ads`, aimed at ad work in Meta Ads Manager. Together the connector and the two components are what the Claude marketplace lists as included in Facebook Ads by Markifact.